`sdk-versions.json` is a JSON resource that lists the latest versions of Anthropic's `ant` command-line tool and its Claude API client SDKs for Python, TypeScript, C#, Go, Java, PHP, Ruby, and Rust (beta). Its full address is:

```
https://platform.claude.com/docs/sdk-versions.json
```

The versions it covers include `2.24.0` for the ant CLI and `2.25.0` for the Python package `anthropic`.